A language-tutoring app raises the difficulty when a learner passes a quiz. The developer adds the new instruction the moment Claude finishes its congratulatory text reply, and the Claude Messages API answers with a 400 error.

The cause is what comes before the instruction. A mid-conversation system message is a `role: "system"` entry in `messages`. When it carries content (`text`, `tool_addition` or `tool_removal` blocks), only two kinds of turn may come directly before it. One is a `user` turn, including one that holds `tool_result` blocks. The other is an `assistant` turn that ends in a server tool result. A plain text reply is neither.

The app should hold the instruction until the learner writes again, then append it. The request's `messages` value becomes:

```json
[
  {"role": "user", "content": "Here are my quiz answers."},
  {"role": "assistant", "content": "All correct!"},
  {"role": "user", "content": "Next lesson, please."},
  {"role": "system", "content": "Use intermediate-level vocabulary from now on."}
]
```